`TOOL_SEARCH_TOOL_REGEX_20251119` is a constant on the nested `Type` of `ToolSearchToolRegex20251119`, the tool search class in the Anthropic Java SDK. The builder for that class is given the constant explicitly through `.type(...)` before `.build()` is called, and the finished tool is added to the Claude API request with `.addTool(...)`. Tool search is non-beta, and its class comes from `com.anthropic.models.messages`.

```java
.addTool(ToolSearchToolRegex20251119.builder()
    .type(ToolSearchToolRegex20251119.Type.TOOL_SEARCH_TOOL_REGEX_20251119)
    .build())
```